Draft the X, escalate, get more facts, watch and wait, something else: these five default branches give a lawyer options to choose from after an NDA triage. Claude is expected to adapt them to the result at hand, since they are a place to begin and not fixed, and the choice stays with the lawyer. In the commercial-legal plugin of Anthropic's claude-for-legal repository, the nda-review skill closes with this next-steps decision tree, as defined under `## Outputs` in the plugin's CLAUDE.md.